It is the week before reporting season, and an operations engineer has cloned Anthropic's `anthropics/financial-services` repository to get the post-earnings agent running. She needs to know which settings to provide and which command to run.

The Earnings Reviewer managed-agent template needs three environment variables: the Anthropic API key and the URLs for its FactSet and Daloopa connectors. From the template's directory, `managed-agent-cookbooks/earnings-reviewer`, she exports them and runs the shared deploy script with the template's name:

```bash
export ANTHROPIC_API_KEY=sk-ant-...
export FACTSET_MCP_URL=... DALOOPA_MCP_URL=...
../../scripts/deploy-managed-agent.sh earnings-reviewer
```

The relative path `../../scripts/` climbs from the template's directory to the repository's `scripts` folder. The script uploads skills, creates the leaf workers, and calls `POST /v1/agents` with the resolved config.